**When exactly does `allOf` work with Claude structured outputs?**
*One of my uses went through, and this one got a 400:*

```json
{ "allOf": [{ "$ref": "#/$defs/code" }, { "pattern": "^A" }] }
```

Structured outputs, Claude's feature for responses that follow a JSON Schema, support `allOf` with two exceptions, each a 400 error. The first is a conflict between the combined schemas, such as one saying `string` and another saying `integer` for `type`. The second applies when `allOf` lists two or more schemas and one of them directly contains `$ref`, `anyOf` or `allOf`.

Your snippet is the second case: two entries, and one holds a `$ref`. Write the referenced definition out in place of the reference. Some rules and limits differ on Claude 5.5 and earlier models.